# How to Join a Meeting with Component View in the Zoom Meeting SDK for Web

These steps follow the Meeting SDK web reference in the Zoom plugin for Claude (anthropics/knowledge-work-plugins). Component View is the option of the Zoom Meeting SDK for Web that supplies embeddable UI components.

**1. Gather the prerequisites.** You need Meeting SDK credentials from the Zoom Marketplace at marketplace.zoom.us, where sign-in is required, along with an SDK Key and Secret. You also need a modern browser: Chrome, Firefox, Safari or Edge.

**2. Install the package from npm.** The reference recommends Component View. Its object, `ZoomMtgEmbedded`, has to come from npm, because the CDN provides only `ZoomMtg`, the full-page Client View.

```bash
npm install @zoom/meetingsdk
```

**3. Start an auth endpoint.** This step is required, as the SDK needs a signature from an authentication backend. Clone Zoom's sample, copy `.env.example` to `.env`, put your SDK credentials in that file and start the service.

```bash
git clone https://github.com/zoom/meetingsdk-auth-endpoint-sample --depth 1
cd meetingsdk-auth-endpoint-sample
cp .env.example .env
# Edit .env with your SDK credentials
npm install && npm run start
```

**4. Create a client, initialize it and join.** Import `ZoomMtgEmbedded` from `@zoom/meetingsdk/embedded` and call `createClient()`. Pass `init` a DOM element as `zoomAppRoot` plus a language, wait for it to finish, and then call `join` with five values: `sdkKey`, `signature`, `meetingNumber`, `userName` and `password`. The `signature` is the one that the backend from step 3 supplies.

```javascript
import ZoomMtgEmbedded from '@zoom/meetingsdk/embedded';

const client = ZoomMtgEmbedded.createClient();

await client.init({
  zoomAppRoot: document.getElementById('meetingSDKElement'),
  language: 'en-US',
});

await client.join({
  sdkKey: SDK_KEY,
  signature: signature,
  meetingNumber: meetingNumber,
  userName: 'User',
  password: password,
});
```